**Why a working Managed Agents integration needs one more header for dreams**

New capabilities on Claude Platform often arrive behind a beta header. By sending such a header with a request, a developer opts in to an experimental feature or a new model capability before it becomes part of the standard API. Dreams are one of these features.

A dream is an asynchronous job that reads an agent's memory store together with 1 to 100 past session transcripts and writes a separate, reorganized memory store. The feature is part of the Managed Agents API on the Claude API, and its status is research preview. Two beta headers are listed as required for it:

- `managed-agents-2026-04-01`
- `dreaming-2026-04-21`

The two headers cover different calls. Session calls use `managed-agents-2026-04-01`, while dream endpoints require `dreaming-2026-04-21`. An application that already runs Managed Agents sessions sends the first header, and that header alone grants no access to dreams. A dream request has to include `dreaming-2026-04-21`.

Code that goes through the Claude SDK leaves this choice to the library, because the SDK picks the matching beta header for every call. In the Python lines below, no header is written by hand:

```python
for listed_dream in client.beta.dreams.list(limit=20):
    print(listed_dream.id, listed_dream.status)
```

The list call goes out with `dreaming-2026-04-21`. A call to `client.beta.sessions.create` in the same program goes out with `managed-agents-2026-04-01`, and memory store calls go out with `agent-memory-2026-07-22`.